`"titles"` is a beta value of `thinking.display`, the Claude Messages API field that sets which text thinking blocks hold. Reasoning blocks hold zero or more thinking titles if the response is streamed, and progress update blocks hold at most one title. The request needs the `thinking-display-titles-2026-12-01` beta header.

```json
{"thinking": {"type": "adaptive", "display": "titles"}}
```